`claude mcp login <name>` runs the OAuth flow of a configured Model Context Protocol (MCP) server straight from your shell. With it, there is no need to open the `/mcp` panel inside a Claude Code session. For a server configured as `sentry`:

```bash
claude mcp login sentry
```

Its counterpart, `claude mcp logout <name>`, clears the stored credentials when you want them removed later.